**How to let Claude in Chrome work while you do something else**

Claude in Chrome, the extension that lets Claude read, click, and navigate websites, supports two kinds of hands-off work: a task you start now and leave running, and a task that starts on a schedule.

**For a task you start now**

1. Open the side panel from the Claude icon in the Chrome toolbar.
2. Describe the task. If you have saved the instructions as a skill, type "/" in the side panel to run it. Skills are how you reuse instructions, and shortcuts are the older method.
3. Enable notifications to be alerted when Claude requires permission or finishes.
4. Switch tabs freely. Claude handles complex, multi-step workflows in the background, but only while Chrome remains open.

**For a task that runs on a schedule**

1. Use scheduled tasks in Claude.
2. If the task needs Chrome, set it up in Claude Desktop.
3. Turn on **Require this computer**.
4. Keep the computer awake and Claude Desktop open, because those are the conditions under which the task runs.

**If your Team or Enterprise organization scheduled shortcuts earlier**

A shortcut is a prompt or workflow saved in the classic side panel, as opposed to the side panel that runs as a Claude Cowork session. On Team and Enterprise plans, shortcuts you already scheduled in the extension continue to run. The classic side panel on those plans can also still schedule new ones.